A nonprofit director is restyling an annual report and can't decide between a calm look, a warm one, an earthy one or plain grays. He wants to know which ready-made options match those moods.

Anthropic's theme-factory skill, in the anthropics/skills repository, describes five of its 10 pre-set themes in terms that fit his question. Ocean Depths is a professional and calming maritime theme. Sunset Boulevard uses warm and vibrant sunset colors. Forest Canopy has natural and grounded earth tones. Modern Minimalist is clean and contemporary grayscale. Golden Hour is a rich and warm autumnal palette. For calm he would look at Ocean Depths, for earthy at Forest Canopy and for gray at Modern Minimalist, and for warmth he can compare Sunset Boulevard with Golden Hour in `theme-showcase.pdf`.